A 3D printing farm runs an agent that reads a failed job's log and decides whether to inspect the printer or the filament batch next. The maintainer wants to try it on a Fable or Mythos model and asks which ones can still stop to weigh the log before choosing.

On Claude Platform this is interleaved thinking: after a tool returns, the model can reason about the result before its next call or its answer. Seven models in those two families support it.

* **Fable:** `claude-fable-5-2`, `claude-fable-5-1` and `claude-fable-5`
* **Mythos:** `claude-mythos-5-2`, `claude-mythos-5-1`, `claude-mythos-5` and `claude-mythos-preview`

The feature is part of adaptive thinking and on by default in the Messages API. To compare how each model reasons about the log, send `thinking={"type": "adaptive", "display": "summarized"}` and read the thinking blocks in each response.